**Q: Can I message a background Claude Code session from the agent list without jumping into it? Bonus points if I can run a shell command or talk instead of typing.**

All three work from the peek panel in agent view (`claude agents`, research preview). Select the row, press `Space`, type your reply, and press `Enter` to send it to that session. Prefix the reply with `!` to send a Bash command instead of a message:

```text
!git status
```

For speech, voice dictation must be enabled in hold mode. With the reply input focused, hold your push-to-talk key and dictate. The same works in the dispatch input at the bottom of agent view, where you describe new tasks.